`claude plugins` and `claude plugin remove` may look like typos, but both are valid in the Claude Code CLI. `claude plugins`, with the trailing s, is an alias of `claude plugin`. `claude plugin remove` is an alias of `claude plugin uninstall`. Typing an alias in your shell runs the same command as the spelling it stands for.